**Doesn't the Claude Messages API cache repeated prompts by itself? I thought I didn't have to do anything.**

In the Messages API, prompt caching is opt-in. It lets the API resume from a previously processed prompt prefix, and you enable it with the `cache_control` field in one of two places.

At the top level of the request, `cache_control` turns on automatic caching, which applies the cache breakpoint to the last cacheable block. On individual content blocks, it sets explicit breakpoints for fine-grained control over what gets cached. This Python SDK call uses the top-level form:

```python
client = anthropic.Anthropic()

response = client.messages.create(
    model="claude-opus-5-6",
    max_tokens=1024,
    cache_control={"type": "ephemeral"},
    system="You are an AI assistant tasked with analyzing literary works.",
    messages=[
        {
            "role": "user",
            "content": "Analyze the major themes in 'Pride and Prejudice'.",
        }
    ],
)
```